Two different jobs in an escape-room company's back office fail with the same message: `409`, `memory_path_conflict_error`. One job adds a hint sheet for a new room, and the other only moves an old sheet to another folder.

Both jobs write to a Claude Managed Agents memory store, a public-beta feature (header `agent-memory-2026-07-22`) that keeps text files, each at a `path`, across agent sessions. This error always means that the path is already occupied, and two calls can trigger it. `memories.create` returns it when its `path` is taken, and the error includes `conflicting_memory_id`. `memories.update` returns it when a rename lands on a taken path.

For the first job, the existing memory can be edited by ID, shown here in the Python SDK:

```python
client.beta.memory_stores.memories.update(
    conflicting_memory_id,
    memory_store_id=store.id,
    content="Hint 1: look under the globe.",
)
```

The second job needs a free destination path.